**Q: How do reminders for Airwallex invoices get to the customer, and what link do they pay from?**

A: Airwallex has no send-reminder or notify tool on an invoice. The invoice-chase skill in Anthropic's small-business plugin therefore routes every Airwallex-sourced reminder through the owner's mail connector, or returns it as copy, with the invoice's `hosted_url` as the pay link. That field has a condition: `hosted_url` exists only when `collection_method` is `CHARGE_ON_CHECKOUT`. An invoice whose method is `OUT_OF_BAND` may have only `pdf_url`. In that case the skill tells Claude to link `pdf_url` instead and to tell the owner that the customer will pay by bank transfer.